Organization settings is the area of Claude Enterprise that holds most of the administrative controls. It covers groups and roles, connectors, governance, spend, and visibility. An admin opens Organization settings to change what a group is allowed to do. It does not govern everything: when groups sync from an identity provider, membership is changed in that provider, and API access is managed separately in Claude Console.